Whenever someone leaves the engineering team at a coworking-space company, the lead developer edits a spreadsheet that records who may call Claude from the room-booking assistant. Everything else the company runs is governed and paid for in Google Cloud, and she wants Claude handled the same way while still using Anthropic's own API.

Claude Models on Google Cloud (Anthropic managed) splits the work along that line. Anthropic operates the Claude API. The company's Google Cloud project is the way in and supplies three things:

- **Authentication:** callers present Google credentials.
- **Access control:** Google Cloud IAM, Google's permission system, decides who gets in, using the roles `roles/claude.admin`, `roles/claude.user` and `roles/claude.viewer`.
- **Billing:** charges go through Google Cloud Marketplace.

This is a different offering from Vertex AI, which Google operates. The SDK clients for the Anthropic managed platform are in beta.